To archive one certificate of a tunnel on the Claude platform, a developer sends `POST /v1/tunnels/{tunnel_id}/certificates/{certificate_id}/archive`; the Tunnels API names this Archive Tunnel Certificate. Retrieving one certificate uses `GET /v1/tunnels/{tunnel_id}/certificates/{certificate_id}`, named Get Tunnel Certificate. The tunnel's identifier and the certificate's identifier both appear in each path. Calls to these endpoints need the header `anthropic-beta: mcp-tunnels-2026-06-22`, and Anthropic warns that the API, being a research preview, can change with no deprecation period.